A freelance web developer named Tomás has inherited a client's old storefront project. He has three questions: whether any of its libraries have published security flaws, which versions would be safer to move to, and whether a new package he is considering is well made and acceptably licensed. He would prefer to answer them without switching between websites and his code.

Sonatype Guide, a plugin for Claude Code, covers all three. It lets a developer scan a project's dependencies, meaning the outside packages the code relies on, for known vulnerabilities. It provides secure version recommendations. It also evaluates open-source components on security, licensing and quality metrics.

All of this happens without leaving the editor, because the plugin connects Claude Code to Sonatype's software supply chain intelligence platform via MCP. Tomás installs it, sets his API token and puts his questions to Claude Code as prompts.